**Which beta header live subagent streaming and effort need in Claude Managed Agents**

Streaming a subagent's text live (per-thread `event_deltas`), starting a session in its create call (`initial_events`), setting how hard Claude works per agent (`model.effort`) and updating an agent without its version all share one beta header. It is the standard Claude Managed Agents one, `managed-agents-2026-04-01`. Python code using the Anthropic SDK can define the value once and pass it to each call as `betas=BETAS`:

```python
BETAS = ["managed-agents-2026-04-01"]
```